# Four mistaken beliefs about the Access Transparency log

Anthropic keeps an append-only, signed transparency log (beta) of Access Transparency events for each enrolled organization, readable through the Compliance API. These assumptions about it are wrong.

**"The log depends on us verifying it."** Anthropic maintains it regardless of whether anyone checks. Verification is optional and exists so that you can confirm the record yourself. The same steps let an auditor check a sample of events you hand over, provided the auditor has an API key with the Activity Feed scope.

**"Proofs can only come from the proof endpoints."** Those endpoints are a convenience. The primary interface is hash tiles, the static, cacheable blocks of hashes defined by C2SP tlog-tiles. A tlog-tiles client with support for ECDSA note keys can compute both inclusion and consistency proofs from them. A generic client needs only a thin wrapper that adds the `x-api-key` and `anthropic-version` headers, plus the `organization_id` parameter when the key belongs to a parent organization.

**"We must record each leaf's version."** A leaf is an event's entry in the log, and its version is the entry's first byte, which tells which fields the leaf commits to. A log may mix versions. The verifier rebuilds the candidate entries for an event and accepts it if the inclusion proof matches one of them. Your obligation is narrower: run a release of `axt-verify`, Anthropic's open-source verifier, that rebuilds the newest version your log writes.

**"Turning the feature off ends the log."** Stopping Access Transparency deletes nothing. The log stays readable and verifiable at the same endpoints, so verification can continue as before. Re-enabling resumes that same log, and consistency proofs reach across the inactive period.